Imagine a response that lists a `model` whose source type is `slack_channel`, meaning the channel set that value itself. Such a response can still misdescribe what Claude does in that Slack channel, because Claude might be applying nothing but the organization-wide values from claude.ai, known as Slack defaults. The condition that opens this mismatch is sharing the channel across workspaces of a Slack Enterprise Grid. It is a known gap of audits run through the Claude Tag API, which is in beta and limited to Claude Enterprise organizations.